**Telling a Claude Agent SDK agent what shape to return**

Agents answer in free-form text by default. Getting validated JSON instead means giving `query()` an object that pairs `type: "json_schema"` with a `schema`, the JSON Schema describing the desired structure. Which option name carries that object depends on the SDK language: Python code uses the snake_case `output_format`, while TypeScript code uses the camelCase `outputFormat` inside `options`.

```python
from claude_agent_sdk import ClaudeAgentOptions

schema = {
    "type": "object",
    "properties": {"headquarters": {"type": "string"}},
    "required": ["headquarters"],
}

options = ClaudeAgentOptions(
    output_format={"type": "json_schema", "schema": schema}
)
```